**`io.modelcontextprotocol/subscriptionId`**

`io.modelcontextprotocol/subscriptionId` is a `_meta` field carried by every notification on a Model Context Protocol (MCP) subscription stream in protocol version 2026-07-28. Its value is the JSON-RPC ID of the `subscriptions/listen` request that opened the stream. Clients use it to correlate each notification with the subscription that produced it. A listen request sent with `"id": 4` leads to notifications tagged like this:

```json
"_meta": {
  "io.modelcontextprotocol/subscriptionId": 4
}
```